An oral history archivist has hundreds of multi-hour interviews to turn into text. She does not need answers in the moment, but she does need a way to follow the work as it progresses.

Batch mode of Zoom AI Services Scribe is the match, as described in the Scribe Transcription Pipeline use case of the partner-built Zoom plugin for Claude (anthropics/knowledge-work-plugins). It is the variant for long recordings or many files, and her collection is both. Requests go to:

```text
POST /aiservices/scribe/jobs
```

The use case names two ways to monitor a batch job: polling, where her code asks repeatedly for the job's state, or webhook notifications, where her server is called with updates. Fast mode, the other option in the flow, is for one short file needing an immediate response, so it does not fit her archive.